The logs of a campsite-booking service show a clean reply to every notification, followed by silence. Its pitch-allocation agent starts working and never finishes, because the hosting setup shuts the process down once the response is sent.

With Claude Managed Agents self-hosted sandboxes, the tools run in your worker, and a webhook-woken worker does its real work after acknowledging the `session.status_run_started` delivery. That work is the background drain, the loop that claims queued items and passes them to `handle_item()`. The process must be kept alive until the drain is done.

Python adds a second precaution. If your framework may garbage-collect the task returned by `asyncio.create_task(drain())`, keep a reference to it:

```python
tasks = set()

# in the webhook handler, after verifying the delivery
task = asyncio.create_task(drain())
tasks.add(task)
task.add_done_callback(tasks.discard)
return {"status": "accepted"}
```

Here `drain` is your coroutine around the work poller.